Whole path segments, not substrings, became the unit of matching when filtering Claude Managed Agents memories by path under a change released on July 2, 2026. A `path_prefix` value on `GET /v1/memory_stores/{memory_store_id}/memories` also needed a trailing `/`. The same change limited `depth` to `0`, `1`, or no value at all, and answered anything else with a `400` error. These rules came with the `agent-memory-2026-07-22` beta header, and July 22, 2026 was set as the day when `managed-agents-2026-04-01` would follow them too.